**Q: I'm starting with Claude Managed Agents through the SDK and I'm a bit lost. Do I have to remember which dated beta string each endpoint wants and pass it every time?**

With the SDK, no. Managed Agents, MCP tunnels and memory stores each require an endpoint-specific beta header: `managed-agents-2026-04-01`, `mcp-tunnels-2026-06-22` and `agent-memory-2026-07-22` respectively on the Claude API. When you call them through the Claude SDK's beta namespace, the SDK attaches the right header for that endpoint automatically. The namespace is `client.beta`, written `client.Beta` in C# and Go, `client.beta()` in Java and Rust, and `$client->beta` in PHP. Adding these headers by hand is only your job if you make raw HTTP requests.